**`--tools` and background code in Code Mode**

*Experienced user here. I launch Claude Code with a list of tool names in `--tools`, in auto mode, with Code Mode on. Long builds never go to the background. Is the flag involved?*

Passing tool names to `--tools` is one of the things to check when Claude waits. Code Mode is the experimental feature where Claude writes JavaScript that makes tool calls; code that Claude waits on stops after ten minutes, while background code can run for up to two hours. The fix is a fresh session: start it in auto mode, have Code Mode on, and leave `--tools` out of the command.